Players in an escape-room venue ask a Claude API hint bot for clues while the clock runs. The developer has heard of a paid speed option but assumes the owner's cap on cost per hint rules it out.

That option is fast mode, and it can still enter the model x effort x thinking sweep as a fourth axis. It does so where it is paired with savings that could keep total cost per task within the cost limit, such as a smaller Claude model. It also enters where the limit admits it, or where the user asked what it buys.

If no such pairing is promising for the hint bot, the options table lists fast mode as "not tried: above your cost limit", with its price from the Fast Mode documentation.